A tool that digests a gaming guild's chat channel glues messages into one long string with `---` between them, hoping references will land on individual messages. The separators are just more characters in the text.

Claude API citations offer a document type made for pre-divided material: custom content. Two settings inside the document's `source` define it. `type` is the string `"content"`, and the field named `content` holds a list of content blocks:

```json
{
  "type": "document",
  "source": {
    "type": "content",
    "content": [
      {"type": "text", "text": "First chunk"},
      {"type": "text", "text": "Second chunk"}
    ]
  },
  "citations": {"enabled": true}
}
```

For the guild digest, each message replaces one of those placeholder texts. This shape differs from an inline plain text document, whose `source` has `type` `"text"`, a `media_type` and a `data` string. The API treats every text block in the list as one chunk and splits nothing further.